**Four workers, one shared allowance**

To archive flagged messages faster, an engineer at a subtitle-translation company started four parallel workers, each capped at 30 fetches per minute. Most requests began failing with 429 errors. The company uses Claude Models on Google Cloud (Anthropic managed).

On that platform, and on Claude Platform on AWS, the beta Safety Cases API allows 40 message reads per minute for the whole organization. Reads beyond that return a 429 error. Four workers at 30 each attempt 120 reads per minute, three times the limit.

The fix is a single throttle shared by all workers, keeping the combined rate at 40 per minute or below. The job should still start as soon as a Safety Case arrives from Anthropic, because messages expire: `content_expires_at` is at most 28 days after the message's `created_at`, and a message can stop being readable earlier.